A Claude Code agent team needs monitoring and steering from the user while it runs. The team consists of a lead session and independent Claude Code instances called teammates, and the feature is experimental and disabled by default. The user should check in on teammates' progress, redirect approaches that aren't working, and synthesize findings as they come in. Letting a team run unattended for too long increases the risk of wasted effort.